File checks (Inference hooks, in beta for Claude Enterprise) center on chats and projects on claude.ai, where the organization's AI security server allows or denies covered uploads. These products and screens aren't checked, or aren't always checked:

* Claude Code and Cowork
* cloud sessions, including a chat that continues as one
* the new version of projects
* the Files API
* Claude Tag
* Claude in Chrome